Reliability in multilingual work with Claude goes up when a prompt says two things outright: the language of the text going in and the language wanted in the reply. A request such as "This report is in Japanese; answer my questions about it in German" covers both. Claude is able to detect the target language automatically, yet stating it is still the recommended approach, a practice known as providing clear language context.